**`--capacity` above one: sizing a Claude Code self-hosted runner**

`--capacity` above one lets a Claude Code self-hosted runner hold several sessions in its container at the same time, idle ones included. Size the container by multiplying one session's CPU and memory values by the capacity. The documented Kubernetes and Docker Compose recipes run `--capacity 4` and set no CPU or memory limits, so add limits that match the capacity you run. A runner is the process that executes cloud sessions inside your network, and self-hosted environments are in public beta on Team and Enterprise plans.